A developer writing an architecture overview for a restaurant inventory app sketches a step where the app's 400 tool definitions are uploaded to a stored index and deleted later. He assumes that letting Claude look up tools requires keeping the catalog somewhere on the provider's side.

The Claude API's tool search tool works without such a step. It is a server-side tool run by Anthropic that lets Claude find and load tools on demand. The tool definitions included in the request are searched in memory on each call, and nothing is stored after the response. His app sends the definitions in the `tools` array with each request.

For the overview's data handling table, two entries apply to `/v1/messages` with tool search. It is eligible for zero data retention, with restrictions that apply to Covered Models. It is not HIPAA eligible.